**Updating the Agent Proxy secrets file after setup**

The secrets file of Claude Code's self-hosted Agent Proxy lists the entries that `secret:<id>` references name. Adding or fixing an entry later takes two moves: put the new file in place, then restart the proxy. On a Linux VM, install the file and restart:

```bash
sudo install -m 640 -o root -g agent-proxy secrets.yaml /etc/agent-proxy/secrets.yaml
sudo systemctl restart agent-proxy
```

In Kubernetes, replace the ConfigMap that holds the file, run `kubectl rollout restart` on the proxy's Deployment, and wait for the rollout. A file that doesn't parse stops the proxy from starting.